**Where do I tell the Agent Proxy service which key and TLS files to load? Flags on `ExecStart`?**

The standard systemd unit for the self-hosted Agent Proxy (public beta, for Claude Code self-hosted runners) passes no flags for this. It sets four environment variables in `/etc/systemd/system/agent-proxy.service`:

```ini
Environment=SELF_HOSTED_AGENT_PROXY_KEY_FILE=/etc/agent-proxy/agent-proxy-key
Environment=SELF_HOSTED_AGENT_PROXY_CA_FILE=/etc/agent-proxy/interception-ca.pem
Environment=SELF_HOSTED_AGENT_PROXY_TLS_CERT_FILE=/etc/agent-proxy/tls.crt
Environment=SELF_HOSTED_AGENT_PROXY_TLS_KEY_FILE=/etc/agent-proxy/tls.key
```

The first names the file holding the Agent Proxy key that you issue on claude.ai. The second names `interception-ca.pem`, which combines the interception certificate authority's key and certificate, so don't point it at `interception-ca.crt`. The last two name the listener's certificate and its private key. Change the paths if your files live somewhere else.